A codebase written against the OpenAI SDK surface can reach Claude through Anthropic's OpenAI SDK compatibility layer, and Swift code using `LanguageModelSession` can do so with the Apple Foundation Models package. Anthropic groups such packages and compatibility layers as libraries and integrations. They are not general-purpose Messages API clients; a developer who needs one of those should use an Anthropic client SDK.